Two engineers tune a Claude travel planner that writes itinerary PDFs. One recorded file locations as absolute paths from his laptop, reasoning that their simple report shows no previews anyway.

The `/claude-api hillclimb` eval workflow has a full report and a lite report. The lite one renders no artifacts at all and only links each trace file, the saved conversation for a case. Both the user and the analyzer, which reads transcripts between rounds to propose changes, open the files named by each attachment's `ref` directly.

Paths therefore matter with either report. Every `ref` should be relative to the flow root, the directory holding variant folders such as `baseline/` and `v2/`:

```json
{"role":"assistant","content":"...","attachments":[{"kind":"pdf","ref":"v2/out/case_12.pdf"}]}
```

The same entry lets the full viewer render the itinerary below that turn and lets lite-report users find it on disk.